A film-festival programming tool chops the front off long conversations with Claude Fable 5.1, and that design is staying. How should it send the surviving turns?

Their thinking fails the prefix check, the preserved-thinking test of each block against the conversation it came from. The same is true after your own summary or a pause after threshold compaction. The Claude API leaves two options.

One is to strip `thinking` and `redacted_thinking` blocks and keep the rest. In Python, for a stored `response`:

```python
kept = {
    "role": "assistant",
    "content": [
        block for block in response.content
        if block.type not in ("thinking", "redacted_thinking")
    ],
}
```

The other is setting `thinking.block_binding.prefix_mismatch_behavior` to `"drop_block"` on every request that includes those turns. It needs the `thinking-binding-controls-2026-08-01` beta header, and on Claude Sonnet 5.5 and Claude Haiku 5.5 it needs adaptive thinking. Neither option restores the reasoning, and output tokens can rise.